**My module only reads Anthropic data sources. Does it still declare the provider?**

*I split out a small Terraform module that creates nothing and just uses Anthropic data sources. Now `terraform init` fails, and it mentions `hashicorp/anthropic`. I never typed that name.*

Terraform searched for that name because your module doesn't say where the provider comes from. The requirement covers data sources as well as resources: any module that uses either one from the Anthropic Terraform provider needs this line in its own `required_providers` block:

```hcl
source = "anthropics/anthropic"
```

Without it, Terraform looks for `hashicorp/anthropic`, and `terraform init` fails. Add the source to the new module, check any other modules that use the provider, and run `terraform init` again.